Showing different Model Context Protocol (MCP) primitives, such as Tools or Resources, to different clients according to their privilege level may sound like a form of progressive disclosure. This topic, called organization for security, is acknowledged as important. It is nevertheless one of the problems with flat primitive lists that fall beyond the scope and mandate of the MCP Progressive Disclosure Working Group.